To locate a credential in a Helm install of the MCP tunnel stack for Claude Enterprise, match it to its Secret. The certificate authority (CA) and server certificate stored by setup are in `mcp-tunnel`. The connect token is in `tunnel-connect` and the setup token in `tunnel-setup`. Your own CA is in `tunnel-ca`, and your own server certificate in `tunnel-tls`. A cluster can show different names after a connect token or your own CA was replaced, and `kubectl -n mcp-tunnel get secrets` reveals the current ones.